**I'm new to Zoom development and setting up an Unreal project. I assume the SDK key and secret both come from my app's page in Zoom Marketplace. Is that right, and do I really need both?**

Yes on both counts. According to the Unreal Meeting SDK reference in the partner-built Zoom plugin for Claude (repository anthropics/knowledge-work-plugins), `ZOOM_SDK_KEY` and `ZOOM_SDK_SECRET` are each marked as required, and you find them in the same place: Zoom Marketplace -> Meeting SDK app -> App Credentials.

They do different jobs. `ZOOM_SDK_KEY` is the SDK signing identity, while `ZOOM_SDK_SECRET` is the server-side signing secret. The same reference advises keeping signing logic outside the Unreal client and not committing secrets.